`not_enabled` and `not_permitted` are the only `comments_status` values that the Compliance API's Security posture endpoint returns, because it does not return attestation comments. Every `comment` in the response is `null`, including for attestations whose comment is displayed on the Security posture page. The combination of `not_enabled` and a `null` `comment` therefore says nothing about whether a comment was saved with the attestation.